A print shop owner has product shots in two places. Some sit in a folder on his laptop, and others arrived from a photographer as links. They belong to many different posters on Etsy, and sorting out which picture goes with which poster is the slow part.

The `bulk-upload-photos` skill, part of the Bulk Photo & Video Upload for Etsy plugin in the Claude marketplace, handles both kinds of input. It uploads product photos from a folder or from links to one or many Etsy listings, and it matches each file to its listing first. The skill is meant for when a seller wants to add, bulk upload or import photos to Etsy listings. Since matching comes before uploading, each of the owner's pictures is paired with a poster listing before it is added.